Getting from a company name to a finished comparable company workbook takes four stages in Anthropic's financial-services repository on GitHub (anthropics/financial-services): collect the company information, build the analysis with a skill, produce an Excel file, and hand over the results. When the user has supplied neither a name nor a ticker, the first stage instructs Claude to ask which company to analyze. The second stage calls for `skill: "comps-analysis"`. This workflow is the one defined for `/comps`, a slash command in the financial-analysis plugin.